**My agent regenerates its system prompt each turn from the current mode and some instruction files. How do I update instructions without breaking preserved thinking?**

Freeze `system` for the conversation. On Claude models with preserved thinking, such as Claude Sonnet 5.5, altering `system` fails the prefix check, which requires content ahead of returned thinking blocks to stay unchanged. Rebuilding it with a date, a mode, or instruction files is such an alteration. Instead, append your own instructions as a system message, meaning an entry in `messages` with `role: "system"`, and state new values in the newest turn. One limit matters for instruction files: the system-message approach is for instructions that are yours. Text that other people can edit needs different handling.